Exporting was the way to hold on to work stored in the Claude Console's legacy Workbench before access ended on August 17, 2026. The July 17, 2026 notice pointed users to the banner and to **Organizational Settings** for this. The export mattered because evals, variables, and saved prompts were unsupported in the replacement tool, the updated Workbench found at platform.claude.com/playground.